**Q: Putting Claude apps gateway behind an ALB. Do I leave the idle timeout alone, or does streaming call for a longer one?**

The worked AWS example raises it. It changes the internal Application Load Balancer's idle timeout from 60 seconds to an hour, which gives a margin above the gateway's streaming keepalive. Claude apps gateway is the private HTTPS endpoint that forwards Claude Code model requests, in this example to Amazon Bedrock. Set the attribute with the load balancer's ARN in `$ALB_ARN`:

```bash
aws elbv2 modify-load-balancer-attributes --load-balancer-arn "$ALB_ARN" \
  --attributes Key=idle_timeout.timeout_seconds,Value=3600
```

The value is in seconds, so `3600` is one hour. It belongs to an ECS Fargate example for customer-managed infrastructure rather than a supported production deployment.